Managed Agents with adaptive thinking, where Claude chooses per request how long to reason, is listed on Google Cloud under one option: Claude Models on Google Cloud (Anthropic managed). That option also has the feature in the Messages API. The models match across both APIs: Claude Haiku 5.5; Claude Sonnet 4.6, 5, 5.5 and 5.6; Claude Opus 4.6, 4.7, 4.8, 5, 5.5 and 5.6; Claude Mythos 5, 5.1 and 5.2; and Claude Fable 5, 5.1 and 5.2.